**Q: Did Wiz's Go PDF library ever ship? Any faster?**

It shipped, and it is faster. Anthropic's Wiz customer story reports that the new Go library, built with Claude Code as a port of the Python library pypdf, was deployed to production within days. It processes PDFs at least 2x faster than the original Python implementation.

The Go library also fully replaced the earlier solution, in which Wiz ran the Python code inside a resource-intensive sandbox, essentially a mini virtual machine. Removing that sandbox lifted a constraint on Wiz's Data Security Posture Management team, which scans customer files for security issues.